The network administrator at a real-estate analytics firm is writing rules for the perimeter around the project that will serve Claude to brokerages. He asks the developers for the exact outside identities to let through, and nobody knows where to find them.

The firm is setting up Enterprise Frontier Safeguards (EFS), a beta feature on Claude Models on Google Cloud (Google managed) that stores retained prompts and responses in the firm's own Cloud Storage bucket. A VPC Service Controls perimeter must allow the EFS service accounts. They are listed in `cms-setup/accounts.tf` in the EFS Terraform module, and they also appear in the commands that link a project and that give access to the encryption key. Because VPC Service Controls can block setup, the firm should speak with its Anthropic account team before starting.